Mei is taking her receiving server down for a migration and wants to pause Anthropic's notifications to it. Her first idea is to flip a setting in Terraform and apply.

That route isn't available. In the Anthropic Terraform provider, `anthropic_beta_organization_webhook` exposes `state` as a read-only attribute. It reports whether deliveries go to the endpoint, and it holds one of two values, "enabled" or "disabled". Terraform never modifies it. To turn the endpoint off, Mei uses the API. The same applies in the other direction: if the API disables an endpoint, switching it back on is also done through the API, and the `disabled_reason` attribute explains why it was disabled.